A junior developer joins a team that runs a support agent on the Claude API. In a cost review, colleagues keep talking about "the stuff we send before the customer even types anything," and he can't tell which parts of the request they mean.

The Claude Cookbook guide "Cost Optimization on the Claude API" has a word for it: the agent's prefix. The prefix is the system prompt plus the tool schema, which is the set of definitions for the tools the agent can call. It is fixed content, present before a single user turn is added.

In the guide's example, a claims adjuster agent for the fictional Acme Insurance, the prefix consists of a system prompt with an embedded underwriting manual of about 12K tokens and the agent's tool schema. A user's message about a particular claim is not part of the prefix.